Members of a city's public swimming pools range from teenagers who write in slang to seniors who send formal letters. The developer behind the pools' help desk routes these messages with Claude and has heard a rumor that one group's requests land with the wrong staff more often.

Bias mitigation is the success criterion that covers this concern. It measures Claude's fairness in routing across different customer demographics.

The method is to audit routing decisions regularly for potential biases. In each audit, the developer calculates routing accuracy, the percentage of tickets correctly assigned on the first try, for every customer group and compares the results. The goal in ticket routing with Claude is consistent accuracy, within 2–3 percent, across all customer groups. A wider gap between teenagers and seniors would miss that target.